`inference.credentials.exchange` points a self-hosted Claude Managed Agents server at your OAuth token endpoint when the supplier is `oauth_exchange`. That endpoint turns the assertion, the signed statement from your callback, into the access token for your model gateway. With only the two fields below, the endpoint receives `grant_type` and the assertion and nothing more. Four optional additions cover endpoints that require more: `client_id`, `scope`, `params`, and `auth`.

```yaml
exchange:
  token_url: "https://login.example.com/oauth2/token"
  grant_type: "urn:ietf:params:oauth:grant-type:jwt-bearer"
```